An adult learner studying history in the evenings dislikes answers chopped into lists, so he plans to put a blunt ban in capital letters at the top of his prompt. Anthropic's article "Best practices for prompt engineering for 2026" rates "NEVER use bullet points" as the less effective approach. It says explaining why something matters yields more targeted responses, particularly with newer models that can reason about underlying objectives.

Its more effective version is: "I prefer responses in natural paragraph form rather than bullet points because I find flowing prose easier to read and more conversational. Bullet points feel too formal and list-like for my casual learning style." According to the article, this wording helps the model understand the reasoning behind the rule, which allows it to make better decisions about related formatting choices. The learner can replace his ban with a sentence giving his reason.